**Reference card: the identifiers that Claude Managed Agents returns in Python**

Each creation call under the Python SDK's `client.beta` namespace returns a value that a later step consumes.

| Value | Returned by | Used for |
|---|---|---|
| `environment.id` | `client.beta.environments.create` | a session's `environment_id` |
| `agent.id`, `agent.version` | `client.beta.agents.create` | a session's `agent` |
| `session.id` | `client.beta.sessions.create` | the trace URL |

**`environment.id`** starts with `env_`. It comes from a call that takes a `name` and a `config`; for a cloud environment the config has `"type": "cloud"` and a `networking` object such as `{"type": "limited", "allow_package_managers": True, "allow_mcp_servers": True}`.

**`agent.id` and `agent.version`** exist because an agent is a reusable, versioned object. A minimal one needs a `name` such as `"Coding Assistant"`, a `model` such as `"claude-opus-5-6"`, and a `tools` list with an entry of type `agent_toolset_20260401`. A session can point at the agent in either of two ways, and both require that `agents.create()` has already run:

```python
by_id = client.beta.sessions.create(
    agent=agent.id,
    environment_id=environment.id,
)

with_version = client.beta.sessions.create(
    agent={"type": "agent", "id": agent.id, "version": agent.version},
    environment_id=environment.id,
)
```

The first passes the plain ID string. The second passes a reference object that states the version as well.

**`session.id`** completes the address of the session's trace: `https://platform.claude.com/workspaces/default/agents/sessions/{session.id}`. The word `default` is correct when the API key belongs to the Default workspace. A key from any other workspace needs that workspace's ID in its place.